**A teammate lost their Claude Security API token. Can I pull it out of the compliance log?**

No. The token itself is never recorded. When a user creates a personal access token for the Claude Security API, the Compliance API feed (`GET /v1/compliance/activities`) logs a `claude_security_access_token_created` activity, and that activity holds only information about the token.

You get `token_id`, the tagged ID of the created token, which looks like `"sctk_..."`. You may also get `expires_at`, a date-time saying when the token expires; it is optional and can be null. The `actor` field shows who performed the activity. That lets you see which tokens were created and by whom, but the `token_id` is an identifier and not the secret your teammate lost.